**Two cache breakpoints in one multi-turn request**

A cache breakpoint is a content block marked with `cache_control` for Claude API prompt caching. The multi-turn example in the Claude Cookbook tutorial (August 14, 2024) used two per request with `claude-sonnet-4-5`. One was fixed on the system message containing the text of Pride and Prejudice. The other moved, sitting on whichever user message was latest. In this Python excerpt, `get_turns()` returns the conversation with the moving marker already added:

```python
system=[
    {"type": "text", "text": system_message, "cache_control": {"type": "ephemeral"}},
],
messages=conversation_history.get_turns(),
```